**Self-test: Claude Managed Agents events and quickstarts**

All five items concern Claude Managed Agents (beta) and its sample apps in the `anthropics/claude-quickstarts` GitHub repository. A session is a running agent instance, and it reports its progress as streamed events.

**1. Which event tells an application that the agent has no work left?**
`session.status_idle`. It marks the final stage of handling a user event, following sandbox provisioning, the agent loop, tool execution and event streaming.

**2. A product manager wants a person to say yes or no to each shell command. Which sample shows that?**
The assistant-ui quickstart, a spreadsheet analyst. Each bash command renders an Allow/Deny gate inline in the chat before the command runs.

**3. Name the two jobs of the AG-UI adapter for Claude Managed Agents.**
It maps each chat thread to a managed session, and it streams replies token by token. The CopilotKit quickstart, a personal finance assistant, uses it.

**4. A community project needs its assistant on Discord and WhatsApp as well as on the web. Where should it begin?**
With the Chat SDK quickstart. That app is delivered as a browser chat on Vercel's Chat SDK, and swapping the Chat SDK adapter carries the same handler to Slack, Teams, Discord or WhatsApp. The adapter in this answer belongs to the Chat SDK and is a different thing from the AG-UI adapter in item 3.

**5. Staff ask similar questions about one set of manuals every day. Which sample lowers the cost of answering them?**
The knowledge wiki quickstart in `managed-agents/knowledge-wiki`. The documents are distilled into a wiki a single time, and later questions are answered from the wiki at a fraction of the cost.